A logistics company is planning an agent that reconciles freight invoices. Its procurement team asks the lead developer whether the agent can run through the company's existing Amazon account, and whether the product behind it is still in testing.

Claude Managed Agents, which runs agents in stateful sessions, is in beta, and Amazon Bedrock is one of the places that offer it. The beta is available on four platforms: the Claude API, Amazon Bedrock, Claude Platform on AWS, and Claude Models on Google Cloud (Anthropic managed). The status is beta on every one of the four, so choosing a different platform does not change the answer that procurement gets.

The beta header for Managed Agents is:

```
managed-agents-2026-04-01
```

The developer can tell procurement that both Amazon Bedrock and Claude Platform on AWS are options, each at beta status.